**How big can a skill be when scanning is on?**

*Q: A colleague told me skills max out at 400 KB once skill scanning is enabled in Claude Desktop on third-party (3P). Mine is around 700 KB of text. Am I stuck?*

It depends on your organization's model list and app version. If the list includes a model that allows larger skills, such as Claude Opus 5.5 or Claude Sonnet 5.5, under a recognized ID, Claude Desktop refuses a skill only when its text exceeds 1 MB, so your skill is within the size limit.

With any other model list, the app won't save a skill that has a text file over 100 KB or more than 400 KB of text. Your colleague may remember older behavior: before Claude Desktop 18.35363.0, the 100 KB and 400 KB limits apply to every model list.